**Q: What are `change.md` and `change.patch` for in a claude-api skill eval? Tempted to skip them.**

Keep them for every variant other than the baseline. In the full viewer that `build-report.mjs` generates, clicking a non-baseline row in the Summary table opens a diff drawer, a panel that shows what changed in that variant and the rationale for the change. The `change.md` / `change.patch` files supply that content.

A variant without them gets an empty drawer, so a reader sees its score with no record of what was modified or why. When your eval has more than one variant, click each non-baseline row before sharing the report. Every drawer should contain a diff and a rationale; for an empty one, add the missing files and rebuild.